**Getting checks to run before every commit**

Priya maintains a payments service, and each time Claude Code is about to commit she types, "Run the checks first." She forgets often enough that broken commits get through.

Claude Code v2.1.286 or later can give that reminder for her. A skill is a folder with a `SKILL.md` file of instructions. When a session starts with a skill named `verify` or `simplify` in place, Claude Code's commit instructions tell Claude to run it right before each commit. Changes to docs or tests are the exception.

Priya saves her checklist as `.claude/skills/verify/SKILL.md` in the repository and starts a new session, because three conditions must hold at session start:

- The skill loads from the enterprise, personal or project location.
- Claude can invoke the skill.
- The `includeGitInstructions` setting is not turned off.